Callback handling in connector sign-up with Claude (beta) begins when the person comes back from Claude's approval page. Your authorization server does four things before it searches for an account:

1. It finds Claude's saved authorization request, using the `state` that your server sent in its own sign-in request.
2. It checks the callback's `iss`.
3. It exchanges the code.
4. It validates the ID token.